Because an action that creates or changes something through Zapier can have real side effects that often cannot be reversed, no such action is meant to run without approval, whatever the business owner requested. Any doubt about the target is also supposed to prompt a confirmation first. These checks come on top of the care applied to reads, and they are the write-action rules that `use-zapier.md` sets for Claude in the build-connector skill of Anthropic's Small Business plugin.